**`--resume` across worktrees and the VS Code settings banner**

`--resume` was improved in Claude Code 2.1.94 to resume sessions from other worktrees of the same repository directly, where it used to print a `cd` command. In that release the VS Code integration also added a warning banner that appears when `settings.json` files fail to parse, so users know their permission rules are not being applied.